**Q: I'm writing an error lookup table for the Zoom Video SDK on Linux. Which codes relate to sharing, and what is 7001?**

Share errors occupy 6001 through 6005 in the `ZoomVideoSDKErrors` enum, per the Linux API reference in the Zoom plugin for Claude (`anthropics/knowledge-work-plugins`). They begin with `Session_Share_Error` at 6001. Code 6002 names a share module that is not ready, 6003 is `Session_Share_You_Are_Not_Sharing`, 6004 names an unsupported share type, and 6005 is an internal share error. Code 7001 is listed separately as the enum's last entry, `ZoomVideoSDKErrors_Dont_Support_Multi_Stream_Video_User`.

```cpp
// Share errors
ZoomVideoSDKErrors_Session_Share_Error = 6001,
ZoomVideoSDKErrors_Session_Share_Module_Not_Ready = 6002,
ZoomVideoSDKErrors_Session_Share_You_Are_Not_Sharing = 6003,
ZoomVideoSDKErrors_Session_Share_Type_Is_Not_Support = 6004,
ZoomVideoSDKErrors_Session_Share_Internal_Error = 6005,

ZoomVideoSDKErrors_Dont_Support_Multi_Stream_Video_User = 7001,
```